Coming from high-volume messaging systems, Oksana expects her new MCP agent to have a way of telling the server "send me five more, then wait". She is building an alert-triage agent and searches for such a handshake before writing any code.

The MCP Events extension as defined in SEP-3415 (created 2026-10-05) has none: this revision has no protocol-level flow control, neither credit-based nor token-based backpressure. The reason is where the time goes. The dominant bottleneck in an MCP event pipeline is LLM inference, and processing a single event may take seconds to minutes of model time. Next to that, delivery rates from typical upstream sources are negligible, so the system is bound by the consumer and not by the producer. Oksana can rely on transport backpressure, server-controlled frequency and prioritization in the client SDK. One known gap remains: a backlog burst on reconnect in push mode.